`ant profile list` is the first of four commands that ready a shell for organization administration with Claude's `ant` CLI. An asterisk in its output marks the active profile, the stored sign-in that commands use when they name none. Write that name down, because the sign-in (which needs the admin role) makes `admin` active in your other shells as well. The remaining commands drop the API key variable, sign in with the `org:admin` scope and export the token. Since they alter environment variables, run them in a shell that you reserve for administration.

```bash
ant profile list
unset ANTHROPIC_API_KEY
ant auth login --profile admin --admin
export ANTHROPIC_AUTH_TOKEN=$(ant auth print-credentials \
  --profile admin --access-token)
```